A logistics company has two screens watching one dispatch agent. The supervisor's console shows text as it is written, while the wall display gets only finished messages. The developer assumed that switching on live text once would cover the whole session.

In Claude Managed Agents (beta), that switch is the `event_deltas[]` query parameter, and it applies per connection rather than per session. When a stream carries buffered events but no `event_start` or `event_delta` preview events, there are two explanations. Either this connection didn't opt in, or the turn never touched the thread being streamed.

The first is quick to check: the wall display must pass the parameter on its own stream. In the Python SDK:

```python
with client.beta.sessions.events.stream(
    session.id, event_deltas=["agent.message"]
) as stream:
    for event in stream:
        print(event.type)
```

If previews remain absent, check whether the work ran on another thread.